A weekend away seems like a good time to let a restaurant-menu translator improve itself, but its developer worries about coming home to a session that spent two days waiting on a yes-or-no dialog.

The `/claude-api hillclimb` flow, which tunes a Claude app against a fixed eval, settles this before the first unattended round. The developer is shown the exact eval runner command and asked to allow it for the session, so no permission prompt can stall a round that nobody is watching.

That allowlist entry is the security boundary for the loop. Whatever the command executes runs under the developer's standing approval. Two precautions follow. The entry should cover the one runner command and nothing broader. The runner's dependencies should also be pinned, with a lockfile and an install through `npm ci`.